Halfway through an agent's donor-letter drafting run, a charity's coordinator decides that the $30.00 allowance was too generous and tries to cut it to $10.00. The update fails. The run has already consumed $12.40.

Lowering the cap on a Claude Managed Agents session budget is allowed, and so is raising it. The one condition is that the new value must be strictly greater than the list cost already consumed, which is the session's spend so far at public list rates. Otherwise the update returns a 400 with this message:

```
budget.max_list_cost must be greater than the session's consumed list cost
```

A value equal to the consumed amount fails as well. The charity's developer can read `usage.list_cost` on the session and choose a figure above it. An `amount` of `"1500"`, which is $15.00 because the unit is cents, is below the old cap and still accepted.